Two analysts give Claude the same task, which installs a Python package. On Tomás's Linux workstation the download never appears in the proxy log, while on Mei's Mac it does.

In Claude Desktop on 3P, the commands that a task runs (`curl`, `pip`, `npm`, `git` and the like) execute in the sandboxed shell, an isolated environment whose proxy behavior depends on the platform. On Linux, these commands connect directly. On macOS and Windows, they follow a PAC (proxy auto-configuration) script, but only while the sandbox has its copy of that script.

To limit which hosts the commands can reach on both machines, their administrator uses `allowedEgressHosts`. That list of hosts applies inside the sandbox on every platform, Linux included, and it sits in front of any proxy.